# Review of a rollout plan: HubSpot access for Claude Tag

An admin drafted the plan below to give Claude Tag access to HubSpot. Each line is followed by a reviewer's comment.

**"Set up a HubSpot MCP server for Claude Tag."**
The HubSpot connector in Claude Tag is not an MCP server. It calls HubSpot's HTTP API, so this line describes a different kind of integration and should be removed.

**"Alternatively, rely on a sales manager's personal claude.ai connector."**
A member's personal claude.ai connector is also a separate thing from this connector. The one for Claude Tag is added under **Organization settings > Claude Tag > Claude's connectors**: click **Add**, select **HubSpot**, fill in the connect form, and click **Connect** to save it.

**"Skip plugins, since the token is enough."**
Keep the plugin. The connector should be paired with the HubSpot plugin from Anthropic's plugin marketplace, because the plugin is what lets Claude know how to call the API.

**"Save the connector first, then decide which channels get it."**
Reverse the order. This will be the first HubSpot credential added from the **Claude's connectors** tab, and the first credential for a service is on in every workspace and channel as soon as it is saved. An admin who wants only some channels to have HubSpot should look into where a new connector applies before clicking **Connect**.

**Revised plan.** Work out the connector's reach, add HubSpot from **Claude's connectors**, pair it with the HubSpot plugin, and click **Connect** last.